Priya maintains the website of a small furniture shop. She has already put the Zoom Cobrowse SDK loader in the page's `<head>`, and now she wants to know how to switch it on and how to tell whether it worked.

The Cobrowse get-started guide in the partner-built Zoom plugin for Claude (repository anthropics/knowledge-work-plugins) initializes the customer side with `ZoomCobrowseSDK.init`. The call takes a settings object and a callback that receives `success`, `session` and `error`:

```javascript
ZoomCobrowseSDK.init(settings, function ({ success, session, error }) {
  if (success) {
    console.log("SDK initialized successfully");
    // session object is now available
  } else {
    console.error("SDK init failed:", error);
  }
});
```

Priya should branch on `success`, because the `session` object is available when that value is true. When it is false, `error` describes why initialization failed, and logging it gives her something to investigate.